At the top of his forecast tool, Tomasz has a stack of hand-written checks that refuse a latitude of 200 or a longitude of -500. He also wishes that callers knew the valid ranges before sending anything.

The Model Context Protocol (MCP) Ruby SDK covers both needs through the tool's `input_schema`, the declaration of its arguments:

```ruby
input_schema(
  properties: {
    latitude: { type: "number", minimum: -90, maximum: 90, description: "Latitude of the location" },
    longitude: { type: "number", minimum: -180, maximum: 180, description: "Longitude of the location" }
  },
  required: ["latitude", "longitude"]
)
```

Constraints such as `minimum: -90` are published as part of the schema that MCP clients see. When a call violates them, the Ruby SDK rejects it before the tool's own code runs, so a latitude of 200 never reaches Tomasz's `call` method.